One shared response type for every `page`-cursor list in the Claude API, including Claude Managed Agents (beta) lists, can't assume an identical set of pagination fields. Under this scheme `next_page` holds the cursor for the following page, and some endpoints add a boolean beside it while others leave it out. Before marking a field as required, look up the endpoint's reference page for its exact pagination fields. The extra boolean is `has_more`, as in this fragment:

```json
{ "next_page": "<cursor>", "has_more": true }
```